Once an end customer's user profile exists, and not before, your platform can request the link that takes the customer to Anthropic's Verification Portal to connect that profile to their organization. The request names the profile in its path and names the action in its body:

```
POST /v1/user_profiles/{id}/action_urls

{"action": {"type": "enroll_end_user"}}
```

This is the Claude API's `action_urls` endpoint, with `action.type` set to `enroll_end_user`. Microsoft Foundry doesn't offer it, and Claude Platform on AWS has a separate `enrollment_url` call.